Two test failures can point to different gates. In the first, `SKILL.md` names a supporting file that was never placed in the Skill's directory, so the Skill does not work correctly by itself. In the second, a test run shows Claude leaving out a validation step or choosing a library other than the one specified. For Agent Skills, the first is an isolation behavior failure and the second is an instruction following failure.